**What a `MessageBatchResult` contains (Claude API)**

`MessageBatchResult`, the processing result for a request in the Claude API's Message Batches, holds different content depending on what happened to that request. If processing was successful, it contains a Message output. If processing failed, it contains an error response. If processing was not attempted, it contains the reason why, such as cancellation or expiration.